# Runbook: installing the Claude app on Slack Enterprise Grid

On Slack Enterprise Grid, getting the Claude app in place for Claude Tag takes two Slack actions, followed by one action on the Claude side.

| Order | Action | Who does it |
|---|---|---|
| 1 | Install the app once for the entire Slack organization | Slack Org Owner or Org Admin |
| 2 | Add the installed app to each workspace where people will use Claude | Slack Org Owner or Org Admin |
| 3 | Pair the whole Grid using one Grid-wide pairing code | Owner in the Claude organization |

## Action 1: install for the organization

Sign in to any one of the Grid's workspaces, not to the Slack organization admin dashboard. Slack presents **Install to entire organization** only to someone who starts from inside a workspace. Then open the Claude for Slack listing at `https://claude.com/claude-for-slack` and select **Add to Slack > Install to entire organization**.

**Warning:** some workspaces may have installed the Claude app individually already. Keep those installations and select **Install to entire organization** regardless. Removing them first is destructive, because uninstalling the app from a workspace deletes the Claude data for that workspace.

## Action 2: add the app per workspace

Now switch to the Slack organization admin dashboard and add the Claude app to every workspace that will use it. The organization-wide install does not cover this. Until a workspace has the app added, its members cannot invite or mention `@Claude`.

## Action 3: pair the Grid

With the Slack work finished, an Owner in your Claude organization links the Grid to that organization with the single Grid-wide code.